**How many rules does it take to close a staging server?**

A mobile puzzle app's backend developer wants Claude to stay away from an upload server during a migration. The server listens on several ports, so she expects to write a rule for each.

One block domain entry on a Claude Tag Bundle covers them. A block entry refuses Claude's requests to the hosts it names, and by default it matches every port, method, and path. With the Python SDK and the Claude Tag API, a beta for Claude Enterprise organizations only:

```python
client = anthropic.Anthropic()

domain = client.beta.organization.claude_tag.bundles.domains.create(
    "capp_011CZkZjLP1cWxj5EtMmdgbq",
    match={"hosts": ["uploads.example.com"]},
    action={"type": "block"},
)
```

The entry doesn't stop every route to the host. Opening a page with Claude's fetch tool is one example. Before relying on the block, she should check which requests domain entries don't cover.